The regex variant of the Claude API's tool search tool, `tool_search_tool_regex_20251119`, has Claude write patterns to find deferred tools, which are tools loaded only on discovery. On the models that support tool search, such as `claude-opus-4-6`, Claude uses broad patterns like `".*weather.*"` and not exact matches. Adding common keywords to a tool's description improves the tool's discoverability.